Developers who want to show Zoom Virtual Agent in an Android app's WebView can follow an ordered list of seven stages, from launch to exit. Setup covers building an intent and configuring the WebView. Two injections follow, first user context config and then a bridge script. After that come callback handling and the routing of URL actions and handoff payloads, and the last stage closes the view and cleans up references. This list is the "Android WebView Lifecycle" page of the virtual-agent skill in the partner-built Zoom plugin, published in the anthropics/knowledge-work-plugins repository on GitHub.